Records of how a customer's eligibility was established need to be in a platform's hands, because Anthropic might audit them under Enterprise Frontier Safeguards (EFS). The platform asserts that it has them, and that it established eligibility as the EFS terms require, through a specific action during onboarding. That action is marking the customer, meaning marking the customer's user profile as eligible for EFS.